**Q: Containers are running, but which service's logs do I read to confirm the link to Anthropic, and what should healthy look like?**

For a Claude Enterprise MCP tunnel on Docker Compose, read the `tunnel-client` log:

```bash
docker compose logs tunnel-client | grep -E "relay authenticated|at capacity"
```

Healthy output has `relay authenticated` lines that name your routes, such as `docs` and `search`, and contains no `at capacity` line. The first message means that Anthropic accepted the connect token.

This check has a limit: it says nothing conclusive about the domain or the certificate. Those are proven only by a real tool call through the tunnel, where a member connects the connector in claude.ai and asks Claude to use one of its tools.